Watching an agent run as it happens, with every tool call and text block followed by the final result, is how the loop works in the Claude Agent SDK for Python. You open a client with `async with`, send through `.query(msg)`, and loop over `.receive_response()`. In the OpenAI Agents SDK the same job is one awaited `Runner.run` followed by reading `final_output`. The Claude class that takes over is `ClaudeSDKClient`.

```python
# OpenAI Agents SDK
result = await Runner.run(agent, msg)
text = result.final_output

# Claude Agent SDK (options is a ClaudeAgentOptions)
messages = []
async with ClaudeSDKClient(options=options) as client:
    await client.query(msg)
    async for event in client.receive_response():
        messages.append(event)
text = messages[-1].result
```